An instance of `BetaRefusalFallbackMiddleware`, placed in the `middleware` list of the `Anthropic` constructor, switches on client-side fallback in the Claude Python SDK. Client-side fallback is a beta feature that retries a refused request on other models. The class receives a list of dicts, and each dict has a `model` key naming one fallback model. The model to try first isn't configured there. It stays in the `model` argument of the beta Messages call.

```python
from anthropic import Anthropic, BetaRefusalFallbackMiddleware

client = Anthropic(
    middleware=[BetaRefusalFallbackMiddleware([{"model": "claude-opus-4-8"}])],
)

response = client.beta.messages.create(
    model="claude-opus-5-5",
    max_tokens=1024,
    messages=[{"role": "user", "content": "What makes a password hash slow to crack?"}],
)
```